**Freshfields and Claude**

Freshfields said, in a statement on Anthropic's Claude for legal teams page, that Claude's capabilities have become an essential part of its proprietary AI-powered solutions. The firm explained that the Freshfields Lab has always aimed to build on the best available technology. It added that it is going further by co-developing agentic workflows with Anthropic that can handle multi-step legal tasks end-to-end.